Ticket releases at a concert venue bring sudden floods of questions to its Claude-powered seating helper. The developer has begun writing failover code that tries one AWS geography after another whenever capacity looks tight. The venue has no preference about where requests are processed.

On Amazon Bedrock's `bedrock-runtime` endpoint, global endpoints suit this case, and they are the recommended option. A global endpoint routes each request dynamically to regions with available capacity, providing maximum availability and uptime. It carries no pricing premium. Global endpoints work best when data residency is flexible, as it is for this venue; applications with data residency or compliance requirements need regional endpoints instead. To switch, the developer adds the `global.` prefix to the base model ID, as in `global.anthropic.claude-opus-4-6-v1` for Claude Opus 4.6, after confirming that the model offers a global endpoint.